`permissions.blockReadsOutsideWorkingDirectories` makes Claude's file tools refuse reads outside your working directories, and it requires Claude Code v2.1.257 or later. The block holds in every permission mode, including `bypassPermissions`. Claude Code denies `Read`, `Grep`, `Glob` and `LSP` calls on such paths and tells Claude to ask you to add the directory with `/add-dir`. Shell commands are not refused the same way.

```json
{
  "permissions": {
    "blockReadsOutsideWorkingDirectories": true
  }
}
```